A fitness studio streams classes through its Next.js site. An instructor reports that she clicks to join a class, and then she sees only the site's navigation bar and an empty black area where the meeting should be.

The studio uses Zoom Meeting SDK Web Client View, which renders a full-page Zoom meeting inside a web application. The zoom-meeting-sdk-web-client-view skill in the partner-built Zoom plugin describes this symptom as an overlay gotcha for single-page apps built with React or Next. A blank or black area, or the app shell showing in place of the meeting UI after joining, can mean that the Zoom UI is rendering behind the app's layout.

The element to check is `#zmmtg-root`, the main meeting container that the SDK adds automatically. The studio's developer needs to ensure that it occupies the viewport and sits above the other fixed elements on the page.